**`execute_with_timeout`: a Python timeout wrapper for the bash tool**

`execute_with_timeout` is an example application-side Python function for Claude's bash tool. Its `session` argument is the application's persistent bash object, which has `execute_command`, `restart` and a `process` started in its own process group. The function runs the command in a one-worker thread pool and waits `timeout` seconds, 30 by default. On expiry it kills the group, restarts the session and returns an error string.

```python
import concurrent.futures
import os
import signal


def execute_with_timeout(session, command, timeout=30):
    with concurrent.futures.ThreadPoolExecutor(max_workers=1) as pool:
        future = pool.submit(session.execute_command, command)
        try:
            return future.result(timeout=timeout)
        except concurrent.futures.TimeoutError:
            os.killpg(session.process.pid, signal.SIGKILL)
            session.restart()
            return f"Error: command did not finish within {timeout} seconds"
```